`ClientOptions.Credentials` is mutually exclusive with `ApiKey` and `AuthToken` in the Anthropic C# SDK v13 for the Claude API. The Java SDK v3 has a matching trio, `apiKey`, `authToken` and `configurationProvider`, on the `AnthropicOkHttpClient`, `AnthropicOkHttpClientAsync` and `AnthropicBackend` builders. Neither SDK counts `null` as setting a credential, and Java also disregards an empty `Optional`. To swap the credential in a C# `ClientOptions` that you built yourself, set the old one to `null` first.

```csharp
// One credential
AnthropicClient client = new() { AuthToken = token };
```